**Do I have to tack `[1m]` onto every model ID to get the big context window in Claude Code on Bedrock?**

Not for the newer models. In Claude Code on Amazon Bedrock, these run with the 1M token context window by default, with no `[1m]` suffix:

* Fable models
* Sonnet 5 and later
* Opus 4.7 and later

That default holds on both the Bedrock Invoke API and the Mantle endpoint, which serves Claude through the native Anthropic API shape. Haiku 5.5 also gets the 1M window by default on the Invoke API.

Opus 4.6 and Sonnet 4.6 on the Invoke API still need their `[1m]` variant. Before Claude Code v2.1.287, the Fable models and Opus 4.7 and later needed the suffix on the Invoke API too.